**Q: All we really have is recorded sales calls. Can a transcript score high enough in the Brand Voice plugin to be fully retrieved and analyzed?**

It can under adaptive scoring, which the discover-brand skill of Tribe AI's Brand Voice plugin for Claude Cowork uses when no formal brand guidelines exist. In the skill reference's made-up example, a sales-call transcript scores 0.345 under default weights. Adaptation raises its explicitness from 0.2 to 0.5 and the CONVERSATIONAL trust weight from 0.6 to 0.85:

```
(1.0×0.30 + 0.5×0.25 + 0.4×0.20 + 0.7×0.15 + 0.4×0.10) × 0.85 = 0.552
```

The stated result, 0.552, is above the 0.5 threshold for deep fetch, the stage at which material is fully retrieved and analyzed. The aim is for conversational sources to contribute meaningfully to guideline generation.